# Reference card: four calls across an agent's life (Claude Managed Agents, PHP SDK)

An agent in Claude Managed Agents is a persistent configuration, created once and then referenced by ID. A session is a run of that agent in an environment. The four beta calls below cover creating, using, auditing and retiring it.

| Stage | Call | What goes in | What to read back |
|---|---|---|---|
| Create | `$client->beta->agents->create()` | `name:`, `model:`, `system:`, `tools:` | `->id`, `->version` |
| Run | `$client->beta->sessions->create()` | `agent:`, `environmentID:`, `asyncTools:`, `title:` | `->id` |
| Audit | `$client->beta->agents->versions->list()` | the agent ID | `->version` and `->updatedAt` per entry |
| Retire | `$client->beta->agents->archive()` | the agent ID alone | `->archivedAt` |

**Create.** Typical values are `name: 'Coding Assistant'`, `model: 'claude-opus-5-6'` and a system prompt in `system:`. The `tools:` array can hold a `BetaManagedAgentsAgentToolset20260401Params::with(defaultConfig: ..., configs: [...])` entry. That form needs PHP SDK 1.0.0 or later, as older releases require `type:` on most `::with()` calls. The result is reusable and versioned, and in production this call belongs in setup, outside the request path.

**Run.** The session names an existing agent, so creation has to come first. The array form selects an exact version:

```php
$session = $client->beta->sessions->create(
    agent: ['type' => 'agent', 'id' => $agent->id, 'version' => $agent->version],
    environmentID: $environment->id,
    asyncTools: ['type' => 'enabled'],
    title: 'Quickstart session',
);
```

Note the uppercase `ID` in `environmentID`.

**Audit.** Chain `->pagingEachItem()` onto `versions->list($agent->id)` and loop over it with `foreach` to walk the version history.

**Retire.** `$archived = $client->beta->agents->archive($agent->id);` needs no version argument, and `$archived->archivedAt` tells when the archiving happened.